**What the user should see after an MCP call succeeds**

A person running a Claude Code plugin command should get a readable result once an MCP (Model Context Protocol) tool returns successfully. The command selects the data in the response that matters, lays it out for display, states in a confirmation message that the action went through, and supplies any relevant links or IDs. These four steps are the advice given under "Success Responses" in the Response Handling portion of the tool-usage guide that ships with the mcp-integration skill in Anthropic's plugin-dev toolkit.